**Q: Is there any proper training for using Claude in Slack? I'd like something structured, and I need to know how much time to block out.**

Claude Academy offers a course called "Introduction to Claude Tag." It has 11 lessons and 1 quiz, and it runs 2.5 hours. Claude Tag is the product that brings Claude into your team's Slack workspace, and the course teaches three things about it: where to hand it work, how to steer and correct it, and the habits that help you and your team get more from it over time. If 2.5 hours is too much right now, the tutorial "Getting started with Claude Tag" takes 3 minutes.